# Glossary: Key Terms in Anthropic's Advolve Case Study

Advolve uses Claude to automate digital customer acquisition. The entries below explain phrases from Anthropic's case study on the company and state who makes each claim. The case study does not specify a Claude model version.

**Return on ad spend (ROAS).** This is the measure of the return that advertising spending brings. The case study reports that with Claude, Advolve increased its customers' ROAS by 15%.

**Operational work time.** This is the subject of the other headline result. The case study credits Advolve's use of Claude with a 90% reduction in it.

**Human-level ROAS.** Co-founder João Sobreira used this phrase to compare the platform's returns with human performance. His claim carries a budget condition and a time frame: the platform reaches human-level ROAS when managing multi-million dollar budgets, in under 30 days.

**Central reasoning.** Sobreira used these words for the role that Claude plays in the platform. "Since Claude powers our platform's central reasoning, we can efficiently manage millions of advertisements simultaneously due to its processing speed," he said.

**Integration.** This refers to connecting Claude to Advolve's system. Sobreira said, "The integration was straightforward, allowing us to focus immediately on building our specialized workflows and features."

Of these entries, the 15% and 90% figures are stated by the case study itself. The claims about human-level ROAS, processing speed and ease of integration are quoted from Sobreira.